A zero on a production trend looks as if the line stopped, which misleads when the real cause is a missing export. Such a day is recorded as `data_complete: false` and drawn as a gap, never as a zero. The same thinking covers individual metrics: one that cannot be computed is stored as null and appears blank on the chart. The Claude for Manufacturing plugin calls this rule "absent is not zero" and applies it to every live dashboard it publishes.